Last month's configuration files look like a clean starting point to the admin of a freelance-design marketplace who is undoing an upgrade. They also describe last month's access, including a contractor group's role that has since been removed.

Old files for self-hosted Claude Managed Agents can give back access taken away later, so four changes are repeated in them before a rollback:

- Set `auth.issuers`, the sign-in issuers, to its current value. Otherwise one person might be able to pass as another.
- Remove access that the new files don't allow, such as that group's role or an allowed host.
- Update every credential replaced during or after the upgrade.
- Turn on the egress gateway if it was turned on after the upgrade. Without it, sandboxes get their earlier network access back.